After rereading a few cases by hand, the author of a crossword-clue generator decides that the grader was too harsh on one variant. They put a higher `solvable` figure into that variant's `metrics` field in `state.json`, rebuild, and find the old number still showing in `report.html`.

This is how the hillclimb report in Claude Platform's eval tooling is designed to behave. `variants[].metrics` is only a fallback for metrics that no example scores. Once `solvable` appears in the `scores` of even one example, the renderer ignores the per-variant value and computes the aggregate from `examples[].results` instead.

A regrade therefore belongs on the individual rows: change `solvable` inside the `scores` object of each affected result, and the variant's overall figure follows at the next render.